# How a tool call passes hooks, mods and rules in Claude Code

A mod is a plugin that runs code inside Claude Code with the permissions of the user who installed it. A mod can register a hook on the `tool.call` event to rewrite, deny or answer a call that Claude makes. Hooks defined in settings files keep running alongside mods, and their position in the order depends on where they were defined.

A `PreToolUse` hook in managed settings goes first, ahead of every mod's `tool.call` hook. When the managed hook blocks the call, no mod's `tool.call` hook runs for it. When the call proceeds and a mod rewrites it, Claude Code runs the managed hooks a second time on the rewritten version, so by default they can still block it.

`PreToolUse` hooks from other settings files and from plugins sit at the opposite end, after the last mod. A mod that answers the tool call itself ends the sequence early: the tool never runs, and those later hooks never run either.

Permission rules add another layer. Claude Code has a built-in guard, the mod `sec-default@builtin`, which loads when the machine has managed settings or a `managed-mcp.json` file, or when the session runs on `/login` credentials for a Team or Enterprise plan. Where the guard loads, `deny` rules take precedence over a user's mod for Claude's calls. An administrator who wants a user's mod to approve some calls that a `deny` rule refuses sets `allowModsToOverrideDenyRules`.

When a call reaches the permission prompt, the prompt appears as Claude Code draws it. In the terminal on v2.1.333 or later, a mod can draw above that prompt by using the `Ask` render site.